# Worked example: a document reader tool for an MCP server in Python

The Claude Academy lesson on defining MCP (Model Context Protocol) tools builds a server named DocumentMCP with version 1 of the MCP Python SDK. It stores every document in memory, in a dictionary called `docs` that maps document IDs to their content. The server has two tools, one for reading documents and one for updating them. This example follows the reader.

```python
from mcp.server.fastmcp import FastMCP
from pydantic import Field

mcp = FastMCP("DocumentMCP", log_level="ERROR")

docs = {"report.txt": "Quarterly totals are attached."}  # sample entry

@mcp.tool(
    name="read_doc_contents",
    description="Read the contents of a document and return it as a string."
)
def read_document(
    doc_id: str = Field(description="Id of the document to read")
):
    if doc_id not in docs:
        raise ValueError(f"Doc with id {doc_id} not found")

    return docs[doc_id]
```

**A valid call.** Suppose Claude calls `read_doc_contents` with `doc_id` set to `report.txt`. The key exists, the function returns `docs[doc_id]`, and Claude receives the document's full content as a string.

**A missing document.** If the ID is `notes.txt`, which is not a key in `docs`, the membership check fails and the function raises `ValueError` with the message "Doc with id notes.txt not found". Error handling in the SDK works through ordinary Python exceptions like this one.

**The type hint.** The annotation `doc_id: str` does real work, because type hints on tool parameters give automatic parameter validation.